After a reorganization at a publishing house, three editors should gain control over the editorial Zoom chat channel and two former leads should give it up. Olga, the systems administrator, wants to script the change and confirm the result.

Channel administrators in the Zoom Team Chat API are managed on one account-level path, which the Zoom plugin's Team Chat reference in anthropics/knowledge-work-plugins lists under the tag Chat Channels (Account-level):

```
/chat/users/{userId}/channels/{channelId}/admins
```

GET lists the channel administrators (`listChannelAdministrators`). POST promotes channel members to administrators (`promoteChannelMembersAsAdmin`). DELETE batch demotes channel administrators (`batchDemoteChannelAdministrators`). Olga's script can send POST for the three editors, DELETE for the two former leads, and then GET to see who holds the role. The path needs both a `userId` and a `channelId`.